Workflow improvements are most effective when Claude can see the materials a team really works with. For that reason, a nonprofit returning its completed planning template to Claude in Claude.ai notes any relevant files in the template and attaches them too: example data, a currently used template, or a sample report that has been anonymized. Claude Academy's workflow improvement planner lists this practice under the tip to include examples or samples where possible.